**Does PayPal have any connection to Anthropic's small business AI course? Who is that course for?**

Yes. PayPal is a partner on Anthropic's AI Fluency for Small Business course, as noted in PayPal's customer case study on claude.com. The course is aimed at small business staff and helps them build practical collaboration skills. It is meant for people in a range of roles, whether they work in customer interactions, back-office management, supply chain operations, or leadership.